A familiar-looking symptom may come from a different cause, so Claude Fable 5 should confirm that the evidence justifies a particular restart, delete, or config edit before running it. The model should likewise hold back from fixing things when a user only wants an assessment:

```text
When the user is describing a problem, asking a question, or thinking out loud rather than requesting a change, the deliverable is your assessment. Report your findings and stop. Don't apply a fix until they ask for one.
```

Both requirements go into a boundary prompt.